A developer on a construction-estimating tool copies a colleague's working `values.yaml` for a second cluster. The colleague used federated authentication, while this cluster gets its credentials by hand. The copied file names no domain anywhere, and he wonders whether he must add one.

He must. In the Anthropic Helm chart for MCP tunnels, in research preview on Claude Platform, `gateway.config.tunnel_domain` is required whenever `setup.enabled` is false. The colleague's file could omit it because, when `setup.enabled` is true, the chart takes the domain from the Secret and injects it as a `-tunnel-domain` flag.

In manual mode the setup component never runs, so he copies the domain from the tunnel's detail page in the Claude Console:

```yaml
setup:
  enabled: false

gateway:
  config:
    tunnel_domain: YOUR_TUNNEL_DOMAIN_HERE
```

The placeholder is replaced with the same value he exported as `TUNNEL_DOMAIN` when generating the server certificate.